**How to log thinking, answer and cache usage from one Claude API call in TypeScript**

One debugging function can show what Claude Opus 5.6 reasoned, what it answered and how its input was billed.

```typescript
import Anthropic from "@anthropic-ai/sdk";

const client = new Anthropic();

const response = await client.messages.create({
  model: "claude-opus-5-6",
  max_tokens: 16000,
  cache_control: { type: "ephemeral" },
  thinking: { type: "adaptive", display: "summarized" },
  output_config: { effort: "high" },
  system: "You are an expert on this large document...",
  messages: [{ role: "user", content: "Summarize the key points" }],
});

for (const block of response.content) {
  if (block.type === "thinking") {
    console.log("Thinking:", block.thinking);
  } else if (block.type === "text") {
    console.log("Response:", block.text);
  }
}

console.log("written", response.usage.cache_creation_input_tokens);
console.log("read", response.usage.cache_read_input_tokens);
console.log("uncached", response.usage.input_tokens);
```

**Step 1: opt in to thinking text.** Leave out `display: "summarized"` and the log shows an empty thinking string. The `display` setting defaults to omitted on Fable 5/5.1/5.2, Mythos 5/5.1/5.2, Opus 4.7+ and Sonnet 5+.

**Step 2: branch on the block type.** `response.content` is an array of blocks that differ by `type`. Thinking blocks hold their text in `block.thinking`, and text blocks hold the answer in `block.text`.

**Step 3: print the cache counters.** The top-level `cache_control` turns on prompt caching for the last cacheable block. Three `usage` fields report the outcome: `cache_creation_input_tokens` counts tokens stored in the cache, `cache_read_input_tokens` counts tokens the cache supplied, and `input_tokens` counts the tokens that were not cached.

**Step 4: attach prices.** Bill `input_tokens` at full price and `cache_creation_input_tokens` at roughly 1.25x, so 10,000 written tokens cost about as much as 12,500 uncached ones. Cache reads cost a fraction of full price, and that fraction depends on the model, so keep it as a per-model value.